A cost estimate for a large asynchronous Claude job should not assume that every request reads its shared opening text from the cache. Requests in such a job have no set sequence, and several can be processed at once. For that reason, hits are provided only on a best-effort basis. Reusing a common prefix is still supported; the combination in question is prompt caching with the Message Batches API, and the limitation concerns how reliably hits occur.